**The `main()` coroutine of the Managed Agents reference tool loop (Python)**

`main()` is the entry point of the asyncio-based reference client that answers tool calls in a Claude Managed Agents session. It talks to the session through an async beta handle that is allowed ten SDK retries, and it holds one `asyncio.TaskGroup` open for the whole run. Every approval prompt and every custom tool execution becomes a separate task in that group, so calls are answered side by side. Python 3.11 or later and `anthropic` 2.19.0 or later are required.

```python
sessions = AsyncAnthropic(max_retries=10).beta.sessions

async def main() -> None:
    async with asyncio.TaskGroup() as group:
        ...  # tasks[step, call_id] = group.create_task(step(call))

asyncio.run(main())
```